An attempt that fails during an eval run can still be billed, so a budget total built only from results would come out too low. The `/claude-api hillclimb` loop for Claude apps includes the billed `usage` of failed attempts, read from every variant's `errors.jsonl` sidecar, and adds it to `cost_usd` summed across all `vN/results.jsonl` files. That sum is cumulative spend, and it comes from the records themselves, never from a running tally.